**Keeping a tool from running in a Claude Agent SDK agent**

Leaving a tool such as `Bash` off the auto-approval list does not stop an agent from using it, since unlisted tools stay available in the Claude Agent SDK. A block that holds no matter how the other settings are configured comes from naming the tool in the deny option. Python calls that option `disallowed_tools`, and TypeScript calls it `disallowedTools`.